**Choosing an identifier for a Claude Code status line cache file**

A script that caches slow results for Claude Code's status line needs an identifier that does not change while a session lasts and that no other session has. Process IDs fail this test because they differ on every invocation. Claude Code already supplies a suitable value in the JSON it passes to the script on stdin: the `session_id` field. In Node.js, once stdin has been collected into `input`, the cache path is built from it:

```javascript
const data = JSON.parse(input);
const sessionId = data.session_id;
const CACHE_FILE = path.join(os.tmpdir(), `statusline-git-cache-${sessionId}`);
```